Hannah, an IT administrator at an insurance firm on Claude Enterprise, borrowed a role-change script from a friend whose company has a Console organization. The script offers `developer` and `billing`, and she is unsure which choices apply to her staff.

For Claude Enterprise organizations, the Claude API's Update User endpoint, `POST /v1/organizations/users/{user_id}`, accepts two roles: `user` and `managed`. The values `developer`, `billing` and `claude_code_user` belong to Console and API organizations, so Hannah removes them from the script.

She also has to check her scopes, the named permissions that a request needs. Changing a User's role to `managed` requires the `write:rbac_groups` scope in addition to `write:members`, so `write:members` alone is not enough for that change. With both scopes in place, she puts the member's User ID in the path and sends this body:

```json
{"role": "managed"}
```